Sixty lines in a concert-venue booking agent touch HTTP headers, and the engineer upgrading it from 0.x to 1.x of the `anthropic` Python SDK has drafted a plan to rewrite them all.

Most can stay as they are. Two kinds of line need an edit. The first is a header name spelled in two casings where the code counted on both lines being sent. Version 1.x matches names case-insensitively and the later entry replaces the earlier, so send one comma-joined value. Whether both were really needed is the code owner's decision. The second is a `bytes` header value, which now raises and needs `.decode()`.

```python
# Before
extra_headers = {"X-Room": "main", "x-room": "annex", "X-Booking": booking_bytes}

# After
extra_headers = {"X-Room": "main,annex", "X-Booking": booking_bytes.decode()}
```

The engineer's scan should look for those two patterns and fix only those.